**`claude-agent-sdk` and `claude_agent_sdk` in Python**

`claude-agent-sdk` is the Python package of the Claude Agent SDK, and `claude_agent_sdk` is the module that Python code imports from it. The hyphenated form goes to pip, and the underscored form appears in import statements. Under the SDK's previous name, the Claude Code SDK, these were `claude-code-sdk` for the package and `claude_code_sdk` for the module.

```bash
pip install claude-agent-sdk
```

```python
from claude_agent_sdk import query, ClaudeAgentOptions
```